Dropping the parsing step from a pipeline that collects JSON from Claude Sonnet 5.5 is possible when the reply already fits your schema exactly. That convenience removes the space where the model might otherwise write out intermediate working, so any reasoning has to happen in its thinking. On a task with several steps, a reply produced with no thinking can come back well-formed and less accurate. The Claude API feature that makes this trade is structured outputs, and it remains the recommended way to request JSON whenever it can be used.